The Meeting SDK Android Guide is a file inside the partner-built Zoom plugin for Claude, which is published in the GitHub repository anthropics/knowledge-work-plugins. Within the plugin, its path is `skills/meeting-sdk/android/android.md`. The guide's scope is integration of the Zoom Meeting SDK on Android, and it lists these areas: default UI, custom UI, authentication, starting and joining meetings, and in-meeting feature modules. The Zoom plugin as a whole is meant for planning, building and debugging Zoom integrations.